**`$.theme.set` and `$.theme.clear` for backdrops**

`$.theme.set` lets a Claude Code mod put a backdrop behind the conversation in the Desktop app's Code tab. The mod passes a `backdrop` to the call and then draws it at the `Backdrop` render site, a place its `ui.render` hook can fill. `$.theme.clear()` takes the backdrop off. Both methods require Claude Code v2.1.319 or later, and backdrops are not drawn in the terminal.